# The Supervisor Guide in the Legal-Clinic Plugin

The legal-clinic plugin in Anthropic's claude-for-legal GitHub repository is built for law school clinics, where law students supervised by clinical professors provide free legal services. One of its skills, build-guide, helps the clinic's supervising attorney write or revise a practice-area guide, which configures how the plugin's student-facing skills behave. It is run as a slash command and takes an optional practice area, such as "immigration" or "housing":

```
/legal-clinic:build-guide
```

The skill calls the supervisor guide the dial that turns student-facing skills from "get the work done" into "teach the student to do the work." By the skill's account, every student-facing skill reads the guide before it produces output, with four effects:

- Intake asks the questions the supervisor wants asked.
- Drafting skills pick a pedagogy posture, meaning how much the skill does versus how much the student does. The choices are assist, guide and teach.
- Review gates route the items the supervisor cares about to the supervisor.
- Cross-plugin checks wrap skills from other plugins in a supervision layer.

To gather these settings, build-guide interviews the supervisor on six topics in a fixed order. It begins with the practice area, moves to intake questions and then pedagogy posture, and finishes with review gates, cross-plugin checks and local rules.

A clinic is not limited to one guide. It can keep several, one for each practice area, so a clinic that handles both housing and immigration matters can hold a separate guide for each. The skill is meant to help a supervisor author a guide in 5–10 minutes per practice area, and running the command again revises a guide.